The only security engineer at a travel booking firm cannot read every change to login and API code, and she wants a first pass that looks for the right weaknesses. The path-filtered "Review Critical Files" example for Claude Code Action, in `docs/solutions.md` of anthropics/claude-code-action, runs only when listed files change. Its prompt to Claude includes:

```
Please provide a security-focused review with emphasis on:
- Authentication and authorization flows
- Input validation and sanitization
- SQL injection or XSS vulnerabilities
- API security best practices
```

The prompt ends with "Post detailed security findings as PR comments." The example allows two tools, one for inline comments and one for `gh pr comment`:

```yaml
          claude_args: |
            --allowedTools "mcp__github_inline_comment__create_inline_comment,Bash(gh pr comment:*)"
```

This list is shorter than the one in the automatic review examples, which also allow `Bash(gh pr diff:*)` and `Bash(gh pr view:*)`.